Two tool servers feed an orchestra's tour-logistics agent, and both speak MCP. The venue-calendar server has users sign in through OAuth, while the instrument-freight server simply issued one fixed token. The developer assumes that two separate storage schemes are needed.

One vault in Claude Managed Agents (beta) covers both cases. A vault is a store of credentials that Anthropic manages, and for MCP authentication it accepts two forms:

- an OAuth credential, which is refreshed automatically;
- a static bearer token.

The calendar login goes in as OAuth, so the developer writes no renewal code for it. The freight token goes in as a static bearer token. Each is added with `POST /v1/vaults/{vault_id}/credentials`, sent with `anthropic-beta: managed-agents-2026-04-01`, and the session picks up the vault when its ID appears in `vault_ids`.